# Self-test: proofs and state in the Access Transparency transparency log

These exercises concern Anthropic's transparency log for Access Transparency events (beta, Compliance API), a Merkle tree whose signed *checkpoints* state a tree size and root hash.

**1. The saved checkpoint has size 240. What does each new size demand: 238, 240, 251?**
At 238, fail, because the log shrank. At 240, both root hashes must be identical. At 251, verify the RFC 9162 consistency proof from size 240 and the saved root to size 251 and the new root.

**2. A new Activity Feed event has no optional field, so two leaf entries are rebuilt (versions `0x01` and `0x02`). Only one leaf hash reaches the root. Pass or fail?**
Pass. The verifier hashes each rebuilt entry, fetches the inclusion proof, and walks the audit path from each hash at the event's index up to the checkpoint's root hash. One match suffices.

**3. What if neither hash reproduces the root?**
The served event is not the one the log committed.

**4. The verifier holds the size-251 checkpoint, and an inclusion proof response carries one of size 253. May the audit path be checked against it at once?**
No. First check that checkpoint's origin line and signatures, then link it into the verified history with a consistency proof.

**5. After one run of a newer `axt-verify` release (Anthropic's open-source verifier), an operator goes back to the earlier release with the same state file. What follows?**
The earlier release reports each event that was waiting for a checkpoint as a verification failure. The operator should have copied the state file before the newer release's first run and handed the earlier release that copy.